Taking over message history means modifying the messages of the Claude SDK tool runner (beta) from inside your loop body. By default the runner handles conversation state itself, appending the assistant message and any tool results to its history after each tool-call turn. You take over for three purposes: retrying a turn by discarding the response and resending, injecting a follow-up message, or building the tool result yourself. The exact method depends on the SDK.